**Q: For my new breakout in the agent-sdk-workshop repo, I was going to connect the tools to our real CRM. Is that how the data works?**

It isn't. A breakout in anthropics/agent-sdk-workshop, the workshop repo for the Python Claude Agent SDK, is an exercise in which attendees assemble pre-built tools and sub-agents into an agent, and every tool there is backed by static JSON in the repo. For a new breakout you write mock data as JSON, matching the shapes described in `freeform/data/README.md`.

The workshop deliberately has no external APIs, no third-party keys and no network dependencies beyond the Claude API, because credential setup is the top cause of workshop derailment. Real integrations belong in production, where you swap out the mock implementations and the `@tool` contract stays the same.